Several developers tell Arjun, the infrastructure engineer, that their Claude Code sessions went back to waiting in the middle of the afternoon, and one never resumed. The company runs sessions on self-hosted runners grouped in a pool, and Arjun wonders whether a runner was pulled out. He asks the Claude Compliance API:

```
GET /v1/compliance/activities?activity_types[]=claude_code_runner_deleted
```

`claude_code_runner_deleted` records a self-hosted runner being forcibly removed from its pool. Sessions that were assigned to that runner are returned to the pool queue, which fits the waiting the developers saw. The exception may explain the session that never came back: one that had already been requeued repeatedly is marked stuck instead of being requeued again.